**How to give a team automatic verification in Claude Code**

These steps produce a verification skill, a Claude Code skill that checks Claude's finished changes, and share it with everyone on a project.

1. **Create the skill folder** inside the project's `.claude/skills` directory. The folder name below is only an example.

```
.claude/skills/verify/
  SKILL.md
  check.sh
```

2. **Write the description in SKILL.md around finished changes.** The description is the trigger. When Claude completes something like a refactor and the change matches that description, the skill fires without a request from the user and follows identical steps on each run.

3. **Put the gates in `check.sh`.** Gates are the checks that a change has to clear, such as the test suite. Claude executes scripts found in a skill folder instead of loading their contents into context, so the tooling travels with the skill.

4. **Add a step that reads the diff for weakened tests.** A passing suite is not sufficient on its own, because a test can be quietly loosened until it passes regardless of the code. The skill confirms from the diff that this did not happen.

5. **Define "done" in the procedure.** The gates must have been run and observed, and the results must be stated explicitly. An impression from the diff that the code looks right does not qualify.

6. **Check the folder into the project.** Once it is in `.claude/skills`, the whole team inherits it. Every teammate's work is checked the same way, automatically, and nobody has to remember to ask.